A logistics software company sells a shipment-exception tool and deploys it on different clouds for different customers. The team wants one agent to farm out carrier checks to other agents, and needs to know where that can run and how mature it is before committing to a roadmap.

The feature is multiagent orchestration in Claude Managed Agents, which coordinates multiple agents within one session. It is in beta, and its beta header is `managed-agents-2026-04-01`. Four platforms offer it, all in beta: the Claude API, Amazon Bedrock, Claude Platform on AWS, and Claude Models on Google Cloud (Anthropic managed). The team should plan for one difference. On Amazon Bedrock, the agent's `multiagent` block takes only the `coordinator` type, so the `multiagent_20261001` type and advisor models are unavailable to customers deployed there.